Remove, the target you drag a widget to on the Android home screen, only takes a Claude-made widget off the screen. It doesn't delete the widget, and it doesn't stop the widget's scheduled task, whose runs count toward your usage limits. To stop the task, delete it under Scheduled in Claude. These Claude for Android widgets are in beta on the Pro, Max, and Ultra plans.